**Grading RAG answers with a model as judge**

Checking whether a retrieval augmented generation (RAG) pipeline produces right final answers requires comparing each output against a known good response. Anthropic's Claude Cookbook guide "Retrieval augmented generation", from July 2, 2024, hands that comparison to a judge model. Across a set of 100 questions, the judge reads the pipeline's Generated Answer beside the reference Correct Answer and returns a `<content>` block holding written reasoning and a boolean result. This procedure is the guide's end-to-end evaluation. A failed answer looks like this:

```
<content>
<explanation>The Generated Answer is incorrect. ...</explanation>
<is_correct>false</is_correct>
</content>
```